A channel's list of plugins is an example of Claude Tag configuration that Terraform doesn't show. Removing the Slack channel from Claude Tag deletes such configuration too, and a removal is permanent. For that reason, look at the channel in claude.ai before deleting its `anthropic_beta_claude_tag_slack_channel` resource block and running the second `terraform apply`, the one that destroys the resource. The resource is part of Anthropic's Terraform provider, built on the Claude Tag API, which is in beta and reserved for Claude Enterprise organizations.